The language red flags in the SEC compliance checklist, a reference file for the compliance skill of Anthropic's Claude for Financial Advisors plugin, are words and patterns to be flagged for rework. They apply to any audience and any channel. The first group consists of "guaranteed," "assure," "promise," "no risk," "risk-free," "can't lose," and "safe" when it is used as an absolute. The checklist is a snapshot of the rules as of July 2026.